On his Mac, Owen asks Claude Code to summarize some CSV exports in `~/Downloads` while he works on something else. He can read the files from his terminal, but the unattended session answers `Operation not permitted`.

Owen dispatched the job as a background session in agent view, Claude Code's research-preview screen opened with `claude agents`. On macOS, the host for background sessions runs as its own process, and it requests access to protected folders separately from the terminal. His terminal's access therefore doesn't settle the matter for the background session.

He has two ways to grant access in System Settings. One is under Privacy & Security > Files and Folders; the other is enabling Full Disk Access for the entry. The same remedy applies when the error appears for `~/Desktop`, `~/Documents`, or another protected location.